The last stages of the nextflow-development skill's GEO/SRA workflow, in Anthropic's bio-research plugin, are FASTQ download and samplesheet generation. Downloads run as parallel transfers with auto-resume. The samplesheet stage then maps SRR accessions to files, pairs R1 and R2 reads, and assigns conditions. After that, the work passes to nf-core pipeline execution, continuing with Step 1 of the skill's main workflow.